**Hey, we're getting the same missed-call webhook from Zoom Phone twice, and some call events never seem to arrive. Is Zoom's delivery just flaky?**

Hold off on blaming delivery. The phone reference in the Zoom plugin for Claude says to validate the event subscription scope and check the webhook logs first. It also says to expect retries and occasional variance in event ordering, so your handler has to tolerate both. Acknowledge each webhook quickly with `200` or `204` and do the processing asynchronously. For the duplicates, implement idempotency, meaning a repeated event has no extra effect, keyed by the event ID or the call identifiers.